Checking whether users clarify their goal or identify their audience in an AI conversation no longer measures AI fluency well at scale. Models have become intelligent enough to take care of some of these behaviors with no help from the user. The behaviors, catalogued in early work on AI fluency, keep some value as coaching pointers for beginners. That is the position of Claude Academy's tutorial "Building AI-fluent organizations," which directs organizations toward mindsets, skills and access instead.